OpenTelemetry Protocol (OTLP) support opens a platform to traces from the Claude API and the Anthropic SDK even when Anthropic does not name that platform as a partner. A trace records one request from end to end, and each step in it, such as a model request or a tool use, is a span. The question to ask about an unlisted observability platform is whether it accepts OTLP, because partner status is not required.